Switching a Windows device from the standard package of Claude Desktop on third-party (3P) to the offline package depends on how many packages are installed, whether the package is provisioned, and which `Version` it has. Gather that information before changing anything. Open Windows PowerShell with elevation, run `Get-AppxPackage -AllUsers -Name Claude` to see the installed packages, and run `Get-AppxProvisionedPackage -Online | Where-Object DisplayName -eq 'Claude'` to see the provisioned ones.